**`AgentDefinition` as the migration target for `handoffs=[...]`**

`AgentDefinition` is the Claude Agent SDK (Python) class for defining a subagent in code, and it is where OpenAI Agents SDK handoff specialists go when an app is ported. Each specialist becomes one `AgentDefinition`, and the set is passed to `ClaudeAgentOptions` through `agents`, a dictionary keyed by name. The orchestrator keeps control after delegating, unlike an agent that hands off.

```python
from claude_agent_sdk import AgentDefinition

approver = AgentDefinition(
    description="Approves expenses under policy limits.",
    prompt="You approve expense submissions that are within policy.",
    tools=["mcp__expense__check_policy"],
)
escalator = AgentDefinition(
    description="Escalates over-limit expenses to a manager.",
    prompt="You escalate over-limit expenses.",
    tools=["mcp__expense__check_policy"],
)
options = ClaudeAgentOptions(
    allowed_tools=["Agent", "mcp__expense__check_policy"],
    agents={"approver": approver, "escalator": escalator},
)
```